**Finding out who belongs to a group with the Claude Compliance API**

To see who the members of a given group are, a client of the Claude Compliance API puts that group's identifier in place of `{group_id}`, ends the path with `/members`, and sends the request with the GET method:

```
GET /v1/compliance/groups/{group_id}/members
```

Each such request concerns the one group named in the path. Anthropic's API reference documents the operation on its Groups page under the name List Compliance Group Members.